**How do I link a tool event to its trace span in Claude Code telemetry?**

*Q: I export both OpenTelemetry events and traces from Claude Code. When I see a `tool_result` event, how do I find the span for that exact tool call?*

Join on `tool_use_id`. Claude Code puts this attribute on `tool_decision` events, on `tool_result` events, and on the `claude_code.tool` span, the span that covers one tool call including the permission wait and the execution. Matching the values pairs each event with the right span. Don't use the event's `span_id` for this purpose: a `tool_result` event in the main session, outside subagents and Code Mode, carries the ID of the turn's `claude_code.interaction` span instead. Tracing is a beta feature that is off by default, so the tool spans exist only after you enable it.